A backend engineer has spent years writing typed service interfaces for a freight-tracking platform. Asked to let dispatchers look up shipments in plain language, he assumes he needs to learn a new style of programming built on parsing free text from a model.

His existing habits carry over to tool use on the Claude API, where the model behaves less like a text generator and more like a function. The integration follows the pattern of any typed interface:

1. Define the schema for the shipment lookup.
2. Handle the callback, which arrives as a `tool_use` block with the tool name and a JSON object of arguments.
3. Return a result in a `tool_result` block.

One thing differs from his earlier work. The caller is a language model, and it chooses which function to call based on the conversation with the dispatcher.